A support-analytics team must explain why last quarter's ticket-classification job missed a category, but the session has since been archived.

The job was a dynamic workflow run in Claude Managed Agents (beta), driven by a plan that the agent wrote. That plan can only be read by asking the agent in a paid turn, and an archived session rules this out. Other cases block it too: no run has happened yet, a run is still open, the agent no longer has the workflow, or the phase names it prints don't match `workflow_run.created`.

The team then works from the run's events and threads: the phases, each thread's first input, and the `system` of agents that the workflow defined. Their write-up and any fix should say that the conclusion is an inference from those events and threads, since nobody read the workflow.